**Reaching the 1M window when the pinned Opus ID has no suffix**

An administrator may pin Opus 4.6 for Claude Code with a plain ID, leaving the context window at its 200K default:

```bash
export ANTHROPIC_DEFAULT_OPUS_MODEL='claude-opus-4-6'
```

Users who need 1M tokens of context can get there without editing that variable. Claude Code can attach the `[1m]` suffix to the model the variable names when a user asks for it in the session by running `/model opus[1m]`. For Sonnet, the equivalent command is `/model sonnet[1m]`.